**Account standing and dropped thinking: which target models?**

The Claude API can leave out a `thinking` block that another account produced if that account is no longer in good standing. The rule is defined by the model that the request goes to, and it covers:

- Claude Fable models and Claude Mythos models
- Claude Opus 5, Claude Opus 5.5 and Claude Opus 5.6
- Claude Sonnet 5.5 and Claude Sonnet 5.6
- Claude Haiku 5.5

For a request to any of these, the call still succeeds and the model replies without the omitted block's reasoning. Because the trigger is the block's origin rather than a change to earlier messages, fixing history edits has no effect on it.